To save time, a surf-forecast company's operator wants to start the previous agent server with the configuration that's live today, including options adopted after the upgrade.

An old self-hosted Claude Managed Agents server can't start with a setting from a later release. A rollback therefore runs on the files that the old release had before the upgrade.

On Kubernetes, put the old server values file and each old sandbox values file in the top directory of the old release's archive. On Docker Compose, work with `.env` and `compose.config.yaml` in the old Compose directory, where the stack ran before.

Those files can give back access removed since then. Update them with the current `auth.issuers` value, removed access, replaced credentials and the egress gateway if it was turned on after the upgrade.